Several agents share one session in a catering-quote builder, and a side panel follows the one that handles menus. A customer asks about table rentals, and the panel receives events but no live text, although the request for previews was set correctly.

With event deltas in Claude Managed Agents (beta), a connection previews only the session thread that it reads. A stream with buffered events but no `event_start` or `event_delta` can mean that the turn never touched that thread. The other cause is a connection that did not pass `event_deltas[]`. To find which thread ran, list them with `GET /v1/sessions/{session_id}/threads`, or in the Python SDK:

```python
for thread in client.beta.sessions.threads.list(session.id):
    print(thread.id, thread.parent_thread_id)
```

A null `parent_thread_id` marks the primary thread, which the session-level stream previews. A child thread's previews appear only on `/v1/sessions/{session_id}/threads/{thread_id}/stream`.